So that a federation rule rejects Google tokens issued for other consumers, its `match.audience` is pinned to the exact value the workload requests. In Workload Identity Federation from Google Cloud to the Claude API, three places agree: the rule, the token request (the metadata server's `audience` parameter, or the second argument to Python's `fetch_id_token`), and the decoded `aud` claim. The shared value is `https://api.anthropic.com`.

```text
GET http://metadata.google.internal/computeMetadata/v1/instance/service-accounts/default/identity?audience=https://api.anthropic.com&format=full
Metadata-Flavor: Google
```